**Half-finished changes in my working tree, nothing committed. Claude Code cloud session or local?**

Local. If you are in the middle of development and your local repository holds uncommitted work, run Claude Code in Claude Desktop, your terminal, or your IDE. Everything stays in one place, and you can iterate quickly without having to commit or push code that isn't ready yet. A cloud session runs on cloud infrastructure and works from a clone of your GitHub repository in an isolated virtual machine, which makes it a fit for tasks based on what is already in GitHub, not for the edits still sitting on your machine.